Months ago, Dmitri, an operations manager on a Claude for Work plan (Team or Enterprise), set up a private Claude project for onboarding materials and invited three colleagues. Now the whole company wants it, one colleague needs fewer rights, and he is unsure whether he can make these changes himself.

He can, because he created the project. Claude projects have three permission levels: "Can view", "Can edit" and project creator. The creator sits at the top, controls everything and decides who sees the project. As creator, Dmitri can share it with specific people or make a private project visible to the entire organization. He can also modify permissions, such as moving a colleague from "Can edit" to "Can view", or remove someone's access as needed. For the onboarding materials, he makes the project visible to the whole organization.